Product designers and developers at a media company keep asking to use AI agents, and the IT lead keeps saying no, because blanket bans are the only control she has. Everyone is frustrated with the slowdown. Cyera, listed on the Claude Marketplace as an AI Security Platform powered by Claude, presents a different approach under the heading "Enable Safe AI Adoption at Scale." Cyera says it introduces a comprehensive runtime safety net, meaning protection that operates while the AI is running. According to the listing, this eliminates the friction of restrictive blocks, so that development and business teams can innovate rapidly. For the IT lead, the proposal is to swap up-front prohibitions for controls at runtime. That outcome is Cyera's own description of what customers can do with the product.